**How long does the Anthropic Go SDK pause before retrying?**

*When I hit a rate limit on the Claude API from Go, does the client resend immediately? I'm wondering whether I have to read a header and sleep myself.*

The Anthropic Go SDK handles the pause for its own retries. If the response includes a `retry-after` header, the client waits for the length of time that the header gives before its next attempt. Without that header, it falls back to a short exponential backoff.

Keep the waits in mind if you pass a context with a timeout. That timeout covers the whole call, retries included, and doesn't restart when the SDK tries again. A limit for each attempt is set separately with `option.WithRequestTimeout()`.